**From skimming the names, it looks like the project tools in Cloze MCP line up one for one with the person tools. Is that right?**

Yes, the names match one for one. The Cloze MCP Server, listed in the Claude Marketplace for Cloze Relationship Management, has seven project tools: `project_add`, `project_change`, `project_count`, `project_find`, `project_find_steps`, `project_tags` and `project_views`. Each has a counterpart among the seven person tools with the same ending, so `project_add` pairs with `person_add`, `project_find_steps` with `person_find_steps`, and `project_views` with `person_views`. Neither group has an extra tool that the other lacks. Together the two groups account for 14 of the server's 20 tools.